**Allowing part of a domain in Claude Tag**

An admin who wants Claude Tag to reach certain paths on a domain, and not the whole domain, can narrow the entry. This became possible on December 17, 2026, with the Claude Code 2.1.352 release. The mechanism is a path pattern on an allowed domain inside an access bundle.